`aws-external-anthropic:Delete*` is a wildcard that matches IAM action names beginning with `Delete` on Claude Platform on AWS. Denying it leaves these three operations allowed:

- Deleting a skill version, which maps to `UpdateSkill`.
- Deleting a session resource, which maps to `UpdateSession`.
- Archiving an agent, which maps to `ArchiveAgent`.

None of those action names starts with `Delete`, even though the first two operations use the HTTP `DELETE` method.